**`default_config.enabled` on the agent toolset**

`default_config.enabled` is the agent toolset setting used to give an agent in Claude Managed Agents (beta) the smallest tool set. The recommendation has two steps: set it to `false`, then enable the tools the agent needs. In the Java and PHP SDKs the name is `defaultConfig.enabled`, and in the C# and Go SDKs it is `DefaultConfig.Enabled`.